Search results in the Claude Cookbook's embedding-based tool search recipe, published November 24, 2025 and written in Python, arrive strongest match first. Every entry has two keys: `tool`, the full definition taken from the `TOOL_LIBRARY` list, and `similarity_score`, converted to a Python float. An entry is built as `{"tool": TOOL_LIBRARY[idx], "similarity_score": float(similarities[idx])}`. The descending order of the `top_k` best tools comes from the expression `np.argsort(similarities)[-top_k:][::-1]`, which is stored as `top_indices`.